**An invite failure that a retry does not fix**

If the Claude API is unable to complete its check of whether an RBAC group named in an invitation grants owner access, it changes nothing and rejects the request to `POST /v1/organizations/invites` with status 400. Sending the identical request again is of no use. The way forward is to make the change from the organization's admin settings in Claude. A client recognizes this case by the value `rbac_group_owner_access_unconfirmed` in `error.details.error_code`.